The Flint plugin, a tool in the Claude plugin marketplace for building and managing websites through conversation, calls for an authentication step after it is installed. The user runs this command:

```
/mcp
```

They then select "Authenticate" for Flint. The plugin connects to Flint's platform via MCP (the Model Context Protocol), and making requests follows this step.